**Q: For the links-versus-embedding question, am I right that the Zoom plugin for Claude has you start with the REST skill before the SDK one?**

That is the order it gives. In its guide "Meeting Links vs Embedding (REST `join_url` vs Meeting SDK)", the partner-built Zoom plugin in Anthropic's knowledge-work-plugins repository lists two skills as needed. First comes `zoom-rest-api`, whose purpose is to create meetings and understand what `join_url` is. The `join_url` is Zoom's meeting link, used to send someone to the Zoom client or Zoom web client. Second comes `zoom-meeting-sdk`, whose purpose is to embed meetings correctly, which applies when a meeting has to run inside your own app.